# Capability walkthrough: protecting the prompt cache on Claude Opus 4.8

A developer whose Claude API agent runs on Claude Opus 4.8 wants to know which mid-conversation changes keep the prompt cache, the stored prefix of tools, system prompt and messages that later requests reuse.

**Updating instructions works with no beta header.** Leave the top-level system prompt alone and append a message:

```json
{"role": "system", "content": "Answer in Spanish from here on."}
```

Claude Opus 4.8 shares this feature with Opus 5, Opus 5.5, Opus 5.6, Fable 5, Fable 5.1, Fable 5.2, Mythos 5, Mythos 5.1, Mythos 5.2, Sonnet 5.5, Sonnet 5.6 and Haiku 5.5.

**Changing tools works in beta.** The same thirteen models accept `tool_addition` / `tool_removal` blocks behind `mid-conversation-tool-changes-2026-07-01` or `inline-tools-2026-09-15`. Claude Sonnet 5 does not accept them.

**Per-turn reminders work with or without a beta.** Claude Opus 4.8 supports a system message with `clear_at: "next_user_message"` behind `mid-conversation-system-clear-at-2026-08-21`. A developer who skips that beta adds a text block after the `tool_result` blocks in the user message and keeps all earlier copies in the transcript.

**Varying effort does not work.** Claude Opus 4.8 is not among the models that offer the cache-preserving effort message. Changing the top-level `output_config.effort` acts like changing thinking parameters, and toggling thinking between requests invalidates the messages cache on every model, Claude Opus 4.8 included. Thinking and effort should be fixed per route.

One effort edit is harmless. Setting `output_config.effort` explicitly to the model's default is treated the same as leaving it out, so the developer can pin the default without a cache penalty.